# Design note: how delegated smart reports access is built in Claude Enterprise

Delegated access lets non-admin members run smart reports, which show how an organization uses Claude. It combines a permission to run reports with a scope that says whom the reports may cover.

## The permission

When the first delegate is saved, smart reports creates two objects in the organization. One is a group named **Smart Reports delegates**. The other is a custom role, also named **Smart Reports delegates**, which is assigned to that group and carries the **Smart Reports delegated admin** permission. Each person added in **Manage access** is placed in the group and gets permission to run reports that way. Editing these roles manually is not recommended.

## The scope

A scope is one of three kinds: **Group**, **Department** or **Cost center**. Groups come from **Organization settings > Groups**. Departments and cost centers are offered only when the identity provider provisions members through SCIM with those attributes. Each person can have up to 50 values of each kind.

## When the chain breaks

Two badges on a person's row in **Manage access** report a broken link.

| Badge | Meaning | Repair |
|---|---|---|
| **Not on Custom roles** | The member's access level changed after they were added | Change it back in **Organization settings > Members** |
| **Needs the permission** | The member has no role that permits running smart reports, for example after removal from the delegates group | Click **Add to the Smart Reports delegates role** on the row |

For the second badge, check the automatic role. If it lost the permission, restore that in **Organization settings > Roles** before re-adding the person.